**OAuth 2.1 requirement for MCP authorization servers**

Authorization servers used with the Model Context Protocol (MCP) are the components that issue access tokens for use at MCP servers. Under the MCP authorization specification, version 2026-07-28, they MUST implement OAuth 2.1, and they must do so with appropriate security measures for both confidential clients and public clients. The OAuth 2.1 text that MCP references is the IETF draft draft-ietf-oauth-v2-1-13.